**Q: Org owner here, Claude Team plan. Any company-wide control over artifacts and connected apps?**

Yes. On Team and Enterprise plans, an owner has an off switch relating to artifacts' use of connected apps, and it applies to the whole organization. The Artifacts admin guide for Team and Enterprise plans is where that control is covered.

For context, Claude artifacts on web and desktop can read from and write to apps a person has connected to Claude, such as Asana, Google Calendar, Slack, or custom connectors. Each person connects their own apps, even in shared or published artifacts, except with live sharing, which shows results from the connection of the editor who shared the artifact.